**I figured the athletedata plugin's tools were all just data fetchers tied to one device brand or another. Is there anything for notes, food or analysis?**

There is, so that picture is incomplete. The tool list in athletedata's Claude marketplace listing includes two analysis tools, `analyze_dose_response` and `analyze_pattern`. It has three coaching note tools: `coaching_note_create`, `coaching_note_get` and `coaching_note_delete`. For meals there are four food log tools: `food_log_entry`, `food_log_get`, `food_log_update` and `food_log_delete`. None of these carries a device brand in its name, and several are named for creating, updating or deleting records. The food tools line up with the listing's statement that Claude can log meals.